A shared accumulator fixture case in the Anthropic SDK for PHP consists of two files with the same basename: `<case>.txt` and `<case>.json`. These cases test the streaming accumulator, which folds stream events into a complete message. Each pair sits in one of two directories, `ga/` for the `/v1/messages` stream or `beta/` for the beta stream:

```
ga/<case>.txt
ga/<case>.json
beta/<case>.txt
beta/<case>.json
```